A graduate student asked Claude to turn survey results into a workbook, and the request succeeded, but her usual parsing code cannot find any reference to the new file. According to the Skills cookbook's CLAUDE.md in anthropics/claude-cookbooks, the response to a Skills request has a different structure from the standard Messages API. The file's identifier sits at `bash_code_execution_tool_result.content.content[0].file_id`. She does not have to walk that path by hand, because the cookbook's `file_utils.py` module provides `extract_file_ids()`, which handles the beta response structure:

```python
from file_utils import extract_file_ids, download_all_files
file_ids = extract_file_ids(response)
```

The same module also provides `download_all_files`, a helper for downloading the generated files. With the IDs extracted, she can retrieve the workbook through the Files API.